Two personas are on Amara's to-do list: a reviewer that inspects her team's code, and a tutor that quizzes new hires on the company's product catalog. She is unsure whether Claude Code's built-in engineering guidance should stay in either.

Both are Claude Code output styles, saved instructions that change Claude's role, tone, and output format. The test is whether the agent still does software engineering work. The reviewer does, and it benefits from Claude Code's security and code-quality guidance, so its frontmatter should set `keep-coding-instructions: true`. The tutor replaces the role entirely, so Amara omits that line, and the coding instructions are left out, as they are by default for a custom style.

The setting has no effect in a session on the shorter system prompt, because those instructions are only in the full one. `CLAUDE_CODE_SIMPLE_SYSTEM_PROMPT` set to `0` selects the full prompt on any model.